**One model works, another one plans**

Some agent designs split labor so that an inexpensive, quick Claude model writes the bulk of the output while a smarter model steps in only to supply strategy. The smarter model looks over the conversation mid-generation and returns either a plan or a correction to the current approach. The task stays with the quicker model, which resumes afterward. On the Claude API this arrangement is the advisor tool (beta), which calls the working model the executor and the consulted model the advisor.